**MCP tunnel, Helm, new release verified. Command to preview it before applying?**

Run this from the directory that holds `values.yaml`, substituting the chart version and digest you verified:

```bash
helm template mcp-tunnel \
  oci://us-docker.pkg.dev/anthropic-public-registry/charts/tunnel:<chart-version>@<chart-digest> \
  -n mcp-tunnel \
  -f values.yaml > rendered.yaml
```

It renders the Claude Enterprise tunnel chart to `rendered.yaml`. Continue only if each `image` in that file has a digest you verified or built for this release.

Check which install you're naming first. Chart 3 must never be deployed over a research preview install of chart 2. With Argo CD, or when you apply `helm template` output, nothing stops chart 3 from replacing that install.